**How do I get access to fast mode for Claude Opus 5? And can I use it through Google Cloud or Microsoft Foundry?**

Contact your account manager, because that is how access to fast mode on Claude Opus 5 is arranged. For this model, fast mode (higher output tokens per second at premium pricing) is a research preview.

The preview is listed for one platform, the Claude API, where it covers both the Messages API and Managed Agents. Neither Google Cloud platform lists Claude Opus 5 for fast mode, and neither Microsoft Foundry hosting option does.

Once you have access, Messages API requests need `speed: "fast"` plus the `fast-mode-2026-02-01` beta header. With Managed Agents, set `speed: "fast"` on the agent's model object.